**What the follow-up request reads after a change**

After one change to a long cached conversation, the following request either picks up the newly cached prefix or starts over. Anthropic checked this on Claude Haiku 5.5, Claude Sonnet 5.5, Claude Opus 5.5, and Claude Fable 5.1 (Messages API, 5-minute prompt cache, October 20, 2026). Reads of the new prefix followed a top-level effort change, a mid-conversation system message, and a 25-token addition to the end of the system prompt. The case that wrote the full 101,000-token prompt a second time was a new status line at the front of the system prompt.